**Security review wants a list: which outputs of Claude's browser toolset do we classify as untrusted?**

All of them that come from a page. With the browser toolset (beta, Claude Python and TypeScript SDKs), treat everything a webpage returns as untrusted input. That includes:

- page text
- screenshots
- console entries
- network entries
- tab titles
- download names

The first two are the obvious ones. The other four look like diagnostics or metadata from the browser, but they belong in the same category and need the same handling. The list gives examples and isn't a boundary, so any other value that a page returns is untrusted as well.